The "CR lookup" step in the Common Room plugin's my-company-context.md reference tells Claude to look up the user's company in Common Room (abbreviated CR) as an Organization. The lookup is meant to return the company's firmographics (descriptive data about the company), its industry and its description. It is the second of five steps for gathering company context, coming after the fetch of the `Me` object. The plugin lives in Anthropic's knowledge-work-plugins repository.